**Q: Sessions on our self-hosted runner leave processes running after Claude goes quiet. Can the runner hang on to an idle session while that work is still going?**

Yes, as of Claude Code 2.1.311. Released on October 26, 2026, it added two options to `self-hosted-runner`: `--hold-idle-file` and `--max-hold-min`. Their purpose is to keep a session that has gone idle for as long as your host reports processes that the session left running. The hold depends on that report from your side: it's your host that signals the leftover processes, and the runner keeps the idle session while it does. Both options were new in 2.1.311 and belong to the `self-hosted-runner` command.